A general counsel runs a team in which each lawyer sorts incoming requests, watches for rule changes and writes updates for executives in a personal way. He asks whether any legal team has written such routines down once for everybody. Anthropic's own has. In the Claude Cowork maturity model in the guide "Deploying Claude across your organization," Anthropic's Legal plugin is the example of Level 4, the level at which every department runs a plugin, described as a curated, admin-provisioned bundle. The Legal plugin covers three kinds of work: intake triage, regulatory monitoring and exec updates. These are encoded once and shared with the whole team. Level 4 is the highest of the model's five levels, and Legal is one of four departments named there, alongside Sales, Finance and Marketing.